**Discovering resources and flags from the shell**

Which resources can the Claude API's command-line tool reach, and which flags does a given command accept? The `ant` CLI answers both questions itself. The first line below lists every resource, and the second shows the flags for creating a message:

```bash
ant --help
ant messages create --help
```

The words `messages create` show the ordering used throughout the tool: the thing to act on, followed by the verb. When a resource sits inside another one, the two names are separated by a colon. This convention is the `resource action` pattern, written in full as `ant <resource>[:<subresource>] <action> [flags]`.